Halfway through a freight quote, Claude asks a shipping company's app to look up a carrier rate. The app's developer splits Claude's reply into pieces, saving the reasoning to a log and putting only the tool request into the history before sending the rate.

The Claude API expects the reply whole. To send thinking blocks back, which are the entries that hold Claude's reasoning and its encrypted `signature`, add the response's `content` to `messages` as one assistant message, unchanged. When returning tool results this is required: every thinking block of the turn in progress must be sent, including any `redacted_thinking` block.

The app should therefore append the full `content` exactly as it arrived, with thinking blocks ahead of the `tool_use` block, and then add the tool result. Editing, reordering or dropping part of a run of thinking blocks returns a 400 error.